Shallower or deeper reasoning from Claude Sonnet 5.6, Opus 5.6 or Opus 5.5 is still available to a PHP developer, even though thinking is always on for these models. Two approaches fail: sending a `budgetTokens` budget returns a 400, and so does `thinking: ['type' => 'disabled']`. The control that works is the effort setting, passed in the `outputConfig:` argument of the Anthropic PHP SDK.